Two return values come back when Go code asks Claude a question: the reply and an `err` to test against `nil`. The request takes `context.Background()` first, followed by parameters that select `anthropic.ModelClaudeOpus5_6`, set `MaxTokens` to 1000 and list the messages as `[]anthropic.MessageParam`. In the Anthropic Go SDK for the Claude API, the method doing this is `Messages.New` on a client from `anthropic.NewClient()`.

```go
client := anthropic.NewClient()
message, err := client.Messages.New(context.Background(), anthropic.MessageNewParams{
	Model:     anthropic.ModelClaudeOpus5_6,
	MaxTokens: 1000,
	Messages: []anthropic.MessageParam{
		anthropic.NewUserMessage(anthropic.NewTextBlock("Name two kinds of clouds.")),
	},
})
if err != nil {
	log.Fatal(err)
}
```